**I'm new to administering Claude Desktop on 3P. A developer wants Code to work on her build server instead of her laptop. Is that possible, and why can't she do it already?**

It's possible through remote sessions over SSH, which let users of Claude Desktop on third-party (3P) run Code sessions on another machine. Code is the Claude Code interface embedded in the app. The feature is off by default and stays off until you, as the administrator, set up SSH remote sessions and allow hosts. The reason for the default is that a session can send your inference credential to the host, so take that into account when you decide whether to allow the build server.